`enabledMcpjsonServers` and `disabledMcpjsonServers` control approval of MCP (Model Context Protocol) servers defined in a project's `.mcp.json` file in Claude Code. Despite the similar spelling, they are unrelated to `disabledMcpServers` and `enabledMcpServers`, the two lists in `~/.claude.json` where Claude Code records, per project, the servers you toggle on or off in the `/mcp` panel.